**Guided setup in Claude Desktop on 3P**

The guided setup is a task that Claude can start as a new user's first task in Claude Desktop on third-party platforms (3P), after the app asks what kind of work the user does (version 20.3155.0 or later). It requires that the user has a connector, a plugin, or a plugin marketplace from the organization's configuration. In it, Claude shows the plugins and connectors that the organization set up. Like any other task, it sends requests to the organization's inference provider.